A purchasing analyst has a request from the engineering team for Anthropic's automated review of pull requests, and she needs to confirm the company can actually use it. The feature is Code Review, and it is part of Claude Ship. According to Anthropic's December 17, 2026 article "The path to an AI-native SDLC", Claude Ship needs two things: GitHub repositories, and a Claude Team or Enterprise plan.

There are also three exclusions. Claude Ship isn't available with Zero Data Retention, with the HIPAA configuration, or with customer-managed encryption keys. The article gives this as an example of why teams should review how different features work with their stack. The analyst's check is therefore to ask where the code is hosted, which Claude plan the company holds, and whether any of those three configurations is in use.